**Q: Which tools does the LSEG swap curve command call, and where does the curve-trading know-how come from?**

The `/analyze-swap-curve` command in the LSEG Financial Analytics Plugin (anthropics/financial-services repository) uses three LSEG tools. `ir_swap` handles swap pricing, `interest_rate_curve` supplies the government curve, and `inflation_curve` supplies the inflation breakevens. Domain knowledge sits in a separate place: the command refers to the **swap-curve-strategy** skill for curve analysis and trade construction. The command file lays out the sequence of tool calls and the calculations at each step, and it points to the plugin's CONNECTORS.md for the list of available tools.